# Design note: why Claude Code refuses some repository uploads

Claude Code uploads your local repository in two situations covered here: when you start a cloud session that uploads it, and when you run an ultrareview of a branch (`/code-review ultra` or `claude ultrareview`). Git attribute rules can tell git to transform a file before storing it. A clean filter that encrypts a file is one example, since the stored version differs from the copy on disk.

Some git settings decide which attribute rules apply to which files. If the upload can't follow one of those settings, it might miss a rule and send a file to the cloud exactly as it sits on disk, without the transformation. Claude Code refuses in that case and uploads nothing. The refusal begins with `Not uploading this working tree` and covers three settings:

- `core.ignoreCase`, which decides whether `.gitattributes` patterns match file names regardless of letter case
- `core.attributesFile`
- `attr.tree`

Each refusal states the setting and the place where it's set, and its last sentence gives the remedy for that case. The three settings have separate fixes, so apply the one in your message. For `core.ignoreCase`, the instruction is to move the line into the repository's `.git/config` or directly into `~/.gitconfig` and then retry.

The named location can be a config file that your git configuration pulls in with an `include` or `includeIf` directive. That remains possible even when the directive's condition doesn't apply to the repository you're uploading, so a file that seems unrelated to the project can still appear in the message.